**Keys, access records and human review: which control answers which question**

Teams adopting Enterprise Frontier Safeguards (EFS), a beta Zero Data Retention offering built on customer-owned storage, often blur three separate controls. Sorting them by question keeps a rollout plan clear.

*Where does the encryption key live?* A customer-managed encryption key (CMEK) sits in your cloud's key service. With EFS on Claude Platform on AWS, such keys are available through AWS KMS. With EFS on Claude Models on Google Cloud (Anthropic managed), the keys are in Google Cloud KMS and the bucket is in Google Cloud Storage. Attaching a key can't be undone, and it switches off some features, so review the list of affected features before you commit.

*Can an Anthropic employee review flagged content?* Anthropic Human Review governs this, and EFS keeps it off at all times. Automated safety monitoring still examines traffic, with no person viewing content at that stage. A small, specialized Anthropic team can review the monitoring's findings when a workspace is on Anthropic-managed storage and has Anthropic Human Review on.

*Is access by Anthropic personnel recorded?* That is the job of Access Transparency, within the scope it covers. On Claude Platform on AWS it turns on for one workspace at a time, so check each workspace separately.

Consider a team adding a second EFS workspace on Claude Platform on AWS. Anthropic Human Review needs no decision, Access Transparency has to be checked for the new workspace, and an AWS KMS customer-managed key should be attached only after the feature check.